**The log line that shows a Claude Desktop SSH time limit is active**

After root writes `{"unattendedLimitMinutes": 60}` to `/etc/claude-desktop-ssh/settings.json` on a Linux host, Claude Code engines there should stop after an hour with no Claude Desktop connected. Confirmation comes one device at a time, from devices on Claude Desktop 6.6395.0 or later. Connect, wait a minute, and read the last line that the device's remote server logged about the file. When that line in `remote-server.log` is newer than the file and says `sets an unattended limit of 60 minutes`, the limit applies to that device.